**Questions and answers on Stripe's use of Claude**

*Who is Stripe, and who ran its Claude Code rollout?*
Stripe powers payments for millions of businesses around the world by building financial infrastructure for the internet. According to Anthropic's customer case study, the rollout of Claude Code, Anthropic's coding assistant, was run by Stripe's developer infrastructure team under Scott MacVicar.

*What specific project does the case study cite as a result?*
It cites a language migration. Using Claude models, with no version specified, a team converted 10,000 lines of Scala into Java in four days. The same job had been estimated at ten engineering weeks if done by hand.

*Why did that migration matter?*
It enabled a newer version of the JDK, the Java Development Kit. Performance improvements that had been stuck behind the required manual effort became possible as a result.

*How did Stripe spread good practice among engineers?*
The team presented at engineering all-hands meetings, ran dedicated training sessions and placed "hint buttons" throughout internal tools. Centralized training proved less effective than local examples: when a team found prompts that suited its own codebase, it shared them within its group.

*Where does Stripe want to take AI next?*
MacVicar describes four quadrants, which are humans only, humans with agents, agents with humans, and agents only. He said Stripe was pushing work into the two mixed quadrants, "humans with agents and agents with humans," and that "The desire is to get to that top quadrant of agents only."